# Design note: one table for key, sign-in and data-access events

This note describes a reporting table fed by three activity types from the Claude API's `GET /v1/compliance/activities` endpoint. All three have an `actor` and the optional fields `id`, `created_at`, `organization_id` and `organization_uuid`, which become shared columns. The remaining columns depend on the type.

**New API keys.** An `api_key_created` activity is logged when a new API key is created. `api_key_id` holds the key's tagged ID. `scopes` is an optional array of strings. `restricted_to_organization` says whether the key was restricted to the organization that created it, as opposed to being granted access across the whole parent organization. That boolean is optional and nullable, so its column allows nulls.

**Apple Watch sign-ins.** An `apple_watch_login_succeeded` activity means that a user's Apple Watch was signed in to Claude, with the sign-in going through the Claude app on that user's iPhone. It needs no columns beyond the shared ones and its `type`.

**Access by Anthropic employees.** An `anthropic_access` activity records an Anthropic employee accessing customer data under a permitted access reason, given in `reason_code` as "incident_response", "safety_review" or "unspecified". The time of the access is in `accessed_at`, a date-time string that is a separate field from `created_at` and gets its own column. The employee's team or department is in `accessor_department`. Both fields are optional and can be null, so the table stores an empty value when either is missing.